**Comparison: Three Groups of Tools in the Workable MCP Server**

The Workable MCP server gives an AI assistant named tools for working with hiring and HR data in Workable. Its Claude marketplace listing prints tool names, and three groups of them can be compared by the records that they address and the verbs that they use.

| Group | Tool names | Verbs |
|---|---|---|
| Candidate information | `get_candidates`, `get_candidate`, `get_candidate_activities`, `get_candidate_activity`, `get_candidate_offer`, `get_disqualification_reasons` | get |
| Departments | `get_departments`, `create_department`, `update_department`, `delete_department`, `merge_department` | get, create, update, delete, merge |
| Employees, events, jobs and account data | `get_employees`, `get_employee`, `get_events`, `get_event`, `get_jobs`, `get_job`, `get_account_custom_attributes` | get |

Departments differ most from the other two rows. That group has five tools and five different verbs, with one tool for retrieval and four whose names describe a change: creating, updating, deleting and merging.

Every tool in the remaining two rows starts with `get_`. The candidate row holds six names, which cover candidates themselves, their activities, a candidate's offer and disqualification reasons. The last row holds seven names, made up of three pairs for employees, events and jobs plus one tool for the account's custom attributes.

A plural and singular pattern appears in both of those rows. `get_candidates` sits beside `get_candidate`, `get_candidate_activities` beside `get_candidate_activity`, and `get_jobs` beside `get_job`. Among the named department tools, retrieval appears only in the plural form, `get_departments`.